TinyFish is a plugin in the Claude marketplace, listed at claude.com/marketplace/plugins/tinyfish-connector. It gives Claude a cloud browser and a web agent with which to search, read, and operate the live web. The listing describes its scope as browser automation, web scraping, web search and fetch, all carried out through a cloud browser agent.